**Q: Do I have to send a separate prompt for every file change, or can Claude handle a multi-file job with the text editor tool?**

One prompt can cover it, because Claude can chain several text editor tool operations to finish a request. Suppose you send this through the Claude API: "Open the ./main.py file and write out a function to calculate pi to the 5th digit. Then create a ./test.py file to test your implementation."

Claude views the existing main.py, replaces its contents with a new implementation that includes the pi calculation function, and then creates test.py with appropriate unit tests. That is a view, a replacement and a file creation from a single instruction. Your application's functions carry out each of those operations as Claude requests them.